**Someone on our team renamed a few GA4 events, and I suspect others are firing twice. Which skill in GA4 Skills by Automations.app should I look at, and what does it work from?**

Look at ga4-event-definition-drift. In the GA4 Skills by Automations.app plugin for Claude, this skill diagnoses duplicate Google Analytics 4 (GA4) events and renamed events, which matches both of your suspicions. It also covers changes to registered custom dimensions and to key-event definitions. For its evidence, ga4-event-definition-drift uses sanitized event-level aggregates and change evidence, according to the plugin's Claude marketplace listing from Automations.app.